A home-renovation estimator ships an internal admin tool to its regional partners. The setup screen has a required field for an Admin API key, and two partners say it doesn't apply to them. One uses Claude Platform on AWS, and the other uses Claude Models on Google Cloud (Anthropic managed).

The partners are right. On both of those platforms, a program uses that platform's credentials in place of an Admin API key. Admin API keys come in two forms: the Console Admin API key for Claude Console organizations (`platform.claude.com`) and the Enterprise Admin API key for Claude Enterprise organizations (`claude.ai`).

The tool's developer should make the field conditional on where the organization lives. He should also check which Admin API endpoints can be called on each cloud platform before enabling a feature for those partners.